**Why a gateway log shows a Claude Code request twice**

An operator reading an LLM gateway's log may see a rejected Claude Code request arrive again with one field missing or altered. The model provider behind the gateway (the upstream) refused a capability, such as effort, context management, the advisor tool, a thinking signature, a `role: "system"` message or the thinking type, and the client tried again with that part dropped or changed. No developer action triggers the second request. This behavior is Claude Code's automatic retry, and most of it depends on the upstream's error wording reaching the client intact.